**Case study: deciding whether fast mode is worth paying for on the Claude API**

A developer has a Claude API feature with long visible output. She has tested an output shape, the removal of commentary between tool calls, and fast mode, which gives faster output at a higher cost. Her manager has set a cost limit per task and wants to know what to ship.

Her first draft showed only the quickest configuration, with fast mode on. That hides how much the other changes achieved. Because a lever that costs money was measured, the rewrite leads with a pair of results: the best configuration costing no more than today, and the best one inside the cost limit. The first tells the manager what is available without added spending. The distance from the first to the second is what the additional dollars purchase.

For both, she lists seconds, quality on the project's eval, cost per task and the count of runs. She also states how many tasks stand behind the before-and-after figures, and marks any comparison run only once as indicative. Since she timed each change by itself, each kept change shows its own measured ratio, labeled that way. After a search over configurations, she would instead show how the result shifts on removing that one change.

The pair sits in the second section of a report ordered like this: today's speed, results, what was assumed, where the time goes, what was tried, and what's left with the next step. She recommends one configuration, says what would change that choice, and leaves the decision to the manager.